**Whose credentials a session uses: identity in Claude Code 2.1.340**

A Claude Code session runs under some account and some set of credentials, and release 2.1.340 changed how several of these are chosen.

The first change concerns expiry. When a Team or Enterprise login expires, Claude Code now usually stops. Previously it continued on a saved Console sign-in.

Remote Control received a related change. It stops when the computer signs in to a different account. In the desktop app, it starts without earlier messages that belong to another account.

For organizations that use Vertex AI and are managed in Anthropic's Enterprise Admin Console, the release added Google sign-in to the `/login` command. That sign-in takes the place of the user's own gcloud credentials.

Self-hosted runners saw a breaking change in the same area. Their sessions now take the cloud provider and the sign-in command from `managed-settings.json`, and the usage lands on the operator's cloud bill. Anthropic's changelog tells operators to delete any provider or sign-in command in that file that they don't want, and to do so before updating. Separately, the runner's orchestrator began removing, on exit, the files it had written to `--debug-dir`.

The gateway gained both a check and a fuller record. The option `managed.require_loaded_settings` makes it refuse a request when the person's Claude Code hasn't loaded the organization's settings. Its audit events began to cover sign-ins, along with each request's IP address and user agent.